**I'm looking over the Postman plugin before adding it to Claude. It's just an API mocking tool, right?**

No, mocking is only one part of it. The Postman plugin for Claude lists six components: `ai-readiness`, `api-discovery`, `api-documentation`, `api-engineer`, `api-mocking` and `api-monitoring`. Between them they cover judging how well AI agents can use an API, finding APIs and their owners, writing and publishing documentation, changing the behavior of an HTTP API, standing in for an API that isn't ready, and running recurring checks. The plugin also includes `SessionStart`, which runs when a session starts.